Two questions often accompany a review of Claude settings: how members are using Claude, and what each custom role permits across connectors and Claude features. Only members with the role type Custom are subject to custom roles. On Claude Enterprise, the adoption and activity figures sit beside the controls, and custom role permissions appear as roles and connectors information, both in the security center.